**Empty-response check in an async tool loop**

The empty-response check keeps a response whose `content` has no blocks out of `messages`. On the Claude API, such a response can end Claude's turn while an async tool call is running, so any loop that stores every response needs the check. Skipping it does not trigger an error, since the API accepts an empty response followed by the late result (the call's delayed `tool_result`). The risk is that Claude might then call `wait` and not report the result.